**Esc vs. Ctrl+C vs. Ctrl+D?**

*Attached to a Managed Agents session with the ant CLI. What does each one stop?*

In the terminal view of `ant beta:sessions connect` (`ant` 1.32.0 or later), the keys act on different things:

- **Esc** acts on the agent. While the agent is running, it sends a `user.interrupt` event to interrupt it.
- **Ctrl+C** acts on your terminal. It detaches you and nothing more.
- **Ctrl+D** detaches as well, when the input line is empty.

Detaching leaves the Claude Managed Agents session running. Connect again later and the CLI loads the full history, so whatever happened in your absence is there to read. If the goal is to halt the agent's work, press Esc before you leave.